**Claude Code quits the moment I launch it and prints `sandbox required but unavailable`. Do I need to reinstall?**

Read the rest of the error message first, since it gives the reason. Claude Code is exiting at startup because Bash sandboxing, which runs Claude's shell commands in a sandbox, can't start in a session that requires it. One example of such a session is one with the `sandbox.failIfUnavailable` setting on. Fix whatever reason the message names, such as a missing `bubblewrap` or `socat` package. Your platform can also be the issue: if you're on native Windows or WSL1, the fix is to run Claude Code in WSL2.